An invoice has been reviewed, the finance lead has signed off in chat, and the Claude agent has permission to pay suppliers. With the full text of one Anthropic prompt block in its system prompt, the agent is still instructed to stop at preparing the payment request and let a person release the funds. Payments, withdrawals and transfers are all off limits for it to initiate, send or release. The instruction comes from the "Payments, account numbers, and financial records" block, which steers Claude but enforces nothing on its own.